**Q: One region feels too narrow and global routing too wide. Can Claude on Bedrock spread requests across just Europe, or just Japan?**

Yes, with an inference profile, which routes Claude in Amazon Bedrock (`bedrock-mantle`, Messages API) requests across multiple regions within one geography. Four geographies exist:

- **JP:** `ap-northeast-1`, `ap-northeast-3`
- **AU:** `ap-southeast-2`, `ap-southeast-4`
- **US:** `us-east-1`, `us-east-2`, `us-west-1`, `us-west-2`, `ca-central-1`
- **EU:** `eu-central-1`, `eu-central-2`, `eu-north-1`, `eu-south-1`, `eu-south-2`, `eu-west-1`, `eu-west-2`, `eu-west-3`

Two entries are easy to miss. Canada (Central), `ca-central-1`, is listed under US, and the EU group includes London (`eu-west-2`) and Zurich (`eu-central-2`).